# Two places, two mechanisms: header resolution for Claude Code plugin archives

Claude Code can draw the HTTP headers for a plugin's `archive` download from two places: the `url` source that a marketplace was registered from, and the plugin's own entry in `marketplace.json`. Each place can list values in `headers` or name a `headersHelper` command that prints them as JSON. Entry-level headers and `headersHelper` both require v2.1.238 or later.

**Reach.** The `url` source is the broader place. Its headers travel with any archive download on the marketplace URL's origin, which is the combination of scheme, host, and port. The entry is narrower, and its headers go with that one plugin's download and no other.

**Timing.** A helper on the `url` source runs often: before each fetch of `marketplace.json` and before each same-origin archive download, although Claude Code reuses a run's output for up to 60 seconds. An entry's helper runs only when a user installs or updates that one plugin by itself.

**Context.** Claude Code tells the command what it is working on through environment variables.

| Helper set on | Variables provided |
| :- | :- |
| Marketplace `url` source | `CLAUDE_CODE_MARKETPLACE_URL`, `CLAUDE_CODE_MARKETPLACE_NAME` |
| Plugin entry | `CLAUDE_CODE_PLUGIN_NAME`, `CLAUDE_CODE_PLUGIN_ARCHIVE_URL` |

When a user has just added a marketplace by URL, the first fetch is what reveals the marketplace's name, so `CLAUDE_CODE_MARKETPLACE_NAME` is unset for that run.

**Conflicts.** A header name that is set twice is still sent with a single value. If `Authorization` is defined both on the `url` source and on the plugin entry, the entry's value is used. If one place defines it both in `headers` and through its command, the command's value is used.